A test harness for a recipe-scaling app follows one helper agent's live output and gives up after 30 seconds of silence, which sometimes cuts off real work. The developer needs a proper signal to stop reading. The helper is a subagent in a Claude Managed Agents (beta) multiagent session, running in its own thread, and the harness reads `GET /v1/sessions/{sid}/threads/{tid}/stream`.

When draining a per-thread stream, break on the `session.thread_status_idle` event, then check its `stop_reason` the same way as for the session-level `session.status_idle` event. The two `stop_reason` fields have the same shape. The check matters because idle has more than one meaning: the thread may be awaiting input, or it may be paused at the session's shared budget, shown as `budget_reached`. The harness should read the reason before it marks the helper's task as finished.